**`kubectl exec` with `nc` from the `worker` container**

This command reproduces a startup check of self-hosted Claude Managed Agents, the test that keeps a sandbox from starting when it can connect to an address that should be blocked:

```bash
kubectl -n cma exec <pod-name> -c worker -- nc -z -w 3 <address> <port> && echo reachable
```

Run it before upgrading in `closed` or `gateway` mode, once per address and port that the mode tests, on a running sandbox pod where no session has run a command. `reachable` means the check would fail. An exit code alone means the address is blocked. An error about the pod or `nc` means no test took place.